**Drawing the data flow for a weather-routing agent**

For a design review, a developer at a sailing app sketches how her Claude Managed Agents agent fetches marine forecasts. Her draft shows the agent calling the forecast tool and reading its result. The session has async tools enabled (`async_tools` set to `{"type": "enabled"}`), so the drawing is missing a step.

With async tools, a beta feature on select models that lets calls run while the agent continues, the agent can't call its built-in, MCP or custom tools directly. The corrected flow has four parts:

1. The agent writes a short script that calls the forecast tool.
2. Anthropic's servers run that script.
3. The tool's result goes to the script that made the call.
4. The agent reads the script's output.

What reaches the agent is the script's output, and the script does the waiting.